Porting a chess club's ratings calculator to a new scoring formula has become a slog. The volunteer pastes a file into a chat, pastes Claude's change back, runs the test suite by hand and pastes in the failures.

Two Anthropic-provided tools on Claude Platform let an agent do those steps itself. The text editor tool reads and modifies files. The bash tool runs tests and build commands.

```json
{
  "tools": [
    { "type": "text_editor_20250728", "name": "str_replace_based_edit_tool" },
    { "type": "bash_20250124", "name": "bash" }
  ]
}
```

Note that the editor's `name` is `str_replace_based_edit_tool`, while bash is simply named `bash`. With both declared, Claude can follow the canonical software-development loop: inspect the code, make an edit, run the tests, and go around again. The two tools are client-executed, so the volunteer's application determines which files and commands are accessible.